**A teammate says the system prompt is always the very start of what Claude caches, with tool definitions tacked on later. True?**

No, tool definitions come before it. Prompt caching on the Claude Messages API builds its cache prefixes in a fixed sequence: `tools` first, `system` second, `messages` last. The three form a hierarchy, and each level is built on top of the ones before it. A `cache_control` breakpoint on a system block therefore covers the tool definitions plus the system content up to that block. A breakpoint inside `messages` covers the tools, the whole system prompt and the conversation up to the marked block. Use that sequence when you work out what a given breakpoint includes.